A backend developer at an online bookshop already uses Ory Network for customer accounts. She now wants her own app to react to Ory through a webhook, and she would rather start from an established pattern than design the handler from scratch. The Ory Agent Plugin for Claude Code includes `ory-build-integration` for this case. The skill wires an Ory Network integration into the user's own application using the ory/integrates template patterns, and its marketplace description gives an Action webhook handler as an example of such an integration. It is meant for when someone wants to add an Ory integration to their app. The bookshop's handler stays in the bookshop's code, so this is the skill she needs. A separate skill in the same plugin, `ory-contribute-integration`, covers contributing an integration back to Ory.